**Reading TRES Finance API types: a lookup from identifier to report**

Each TRES Finance report has an API type, an identifier for generating it programmatically, and some identifiers differ from the report's display name. The descriptions below are those of `tres-report-advisor`, the report-recommending skill in the TRES Finance plugin for Claude Code.

**Balances**
- `RAW_BALANCES` is Asset Balances, with current quantity, fiat and cost basis.
- `RAW_BALANCES_V2` is Asset Balances V2, which presents current balances in a cleaner layout for sharing.
- `HISTORICAL_BALANCE` is Asset Balances + Time Capsule, for reconstructed past balances.
- `ARCHIVED_BALANCES` is Asset Balances - Archives, taken from a specific past commit snapshot.
- `BALANCE_TRENDS` is Balance Trends, which detects change by setting current against previous balance.

**Cost basis**
- `COST_BASIS_INVENTORY` is Cost Basis Inventory, showing how acquisitions build the cost basis stack.
- `COST_BASIS_STACK_PER_ACCOUNT` is Cost Basis Stack Per Wallet, listing individual tax lots with unrealized gains.
- `COST_BASIS_ROLL_FORWARD` is Cost Basis Roll Forward, the opening-to-closing movement of cost basis.

**Reconciliation and period-end**
- `ASSET_ROLL_FORWARD` is Asset Roll Forward, a quantity roll forward with a safety check.
- `RECONCILIATION_LEDGER` is Ledger Reconciliation, the full 5-layer reconciliation of on-chain against book.
- `REEVALUATION` is Revaluation, covering unrealized gains, mark-to-market and impairment.

**Pricing**
- `DAILY_ASSET_PRICING` is Asset Fiat Values, with hourly asset prices for a day. The skill recommends it when pricing looks wrong, and a Price Source reading "manual" means that someone overrode the price.